**Getting a PDF on screen**

Before a site meeting, a building contractor named Ines wants to bring up a specification document saved as a PDF. She hasn't decided whether it needs any notes. For now she only wants to see the pages while working with Claude.

In the PDF Viewer plugin for Claude, the command for this is `/open`:

```
/open
```

Its description is one line: "Open a PDF in the interactive viewer". That viewer is the live interactive one in which the plugin lets users view, annotate, and sign PDFs.

The plugin has four slash commands, and `/open` is the one whose stated job is displaying the document, which is all Ines needs at the moment. If she later finds something to mark, a field to complete, or a place to initial, the plugin offers `/annotate`, `/fill-form` and `/sign` for those tasks.